The portfolio workflow of the code-modernization plugin for Claude Code, `code-modernization:modernize-portfolio-assess`, divides its work between agents and code. Each survey agent returns one row of metrics for its system, and the workflow then calculates the COCOMO index, a relative size measure for ranking systems, in code, which keeps the formula identical across rows. A session that dies partway through the sweep can be relaunched with `resumeFromRunId`, and systems that had already finished come back from cache.